**A slow tool whose output can't be deferred**

For most slow custom tools on the Claude Messages API, you can acknowledge the call as running and supply the output later, using the same content that any tool result accepts. One kind of output rules that pattern out. For it, let the tool run to completion, then answer the call once, with a final result as the first result. Neither a running result nor a late result under async tools can hold this kind of output: `tool_reference` blocks.